**I'm writing instructions for our admin. Which Claude Console page and option set a workspace to 30-day retention?**

For an organization with legacy zero data retention (Legacy ZDR), send the admin to the Data retention page, `platform.claude.com/data-controls/retention`. They pick the workspace in the dropdown menu at the top, select **Standard data retention**, click **Save**, and accept the terms in the confirmation dialog. Mention both labels in your instructions: some organizations, such as those approved for Enterprise Frontier Safeguards, see the option named **Anthropic managed**.

Include the warning as well. If your Business Associate Agreement (BAA) covers protected health information (PHI) only when you use zero data retention, don't send PHI through a workspace that has 30-day retention.